*I assumed output is billed by how much the model writes, period. Two Claude Haiku 5.5 calls each returned about 10,000 tokens, but one charged much more for output. How?*

Compare the prompts. On Claude Haiku 5.5, the length of the prompt determines which per-token output rate applies. When the prompt is up to 100,000 tokens, output costs $0.50 per million tokens. When the prompt is over 100,000 tokens, output costs $2.50 per million tokens.

With 10,000 output tokens, that works out to $0.005 after a prompt within the threshold and $0.025 after a prompt beyond it. Your more expensive call most likely sent a prompt over 100,000 tokens, so an equally long response was billed at five times the rate.